**Query parameters of List Skills (`GET /v1/skills`)**

List Skills, a beta endpoint of the Claude API at `GET /v1/skills`, takes three query parameters, and all of them are optional. `limit` is a number that sets the page size. `page` is a string holding a pagination token, which selects a specific page of results. `source` is a string that filters the list by who created each skill. This request sets two of the three:

```bash
curl "https://api.anthropic.com/v1/skills?limit=50&source=custom" \
    -H 'anthropic-version: 2026-10-21' \
    -H "Authorization: Bearer $ANTHROPIC_API_KEY"
```